Mei, a data analyst, is designing a spreadsheet that tracks invitations to her agency's Anthropic organization. Until now she has typed in names and dates by hand. Before automating it, she needs to know which columns a lookup of one invitation could fill.

The Claude API's Get Invite endpoint, `GET /v1/organizations/invites/{invite_id}`, retrieves an invite by ID. Its example 200 response contains ten fields: `id`, `accepted_at`, `created_by`, `email`, `expires_at`, `invited_at`, `rbac_group_ids`, `role`, `status` and `type`. Mei creates a column for each one. Two of them need extra handling in a flat sheet, because in the example `created_by` is a nested object and `rbac_group_ids` is an array of strings. The other eight example values are plain strings that fit in a single cell.